A security reviewer is mapping where data goes before her company moves its coding agent onto its own servers. A colleague has told her that "nothing leaves," and she wants to check that claim.

It is only partly right. In Claude Code self-hosted environments, which run sessions on an organization's own infrastructure, repository checkouts, build artifacts, secrets and any files a session creates or modifies stay on infrastructure the organization provisions. The conversation itself does leave. Prompts, responses and tool results, which can include code that Claude reads, are sent to Anthropic for inference. The session transcript is also stored, so that a session can be picked up from any surface. Her data map should therefore show files and secrets staying on company infrastructure, and conversation content, possibly including code, going to Anthropic.